**Authentication times out although the JWT is valid**

When a Zoom Meeting SDK for Windows application hits an authentication timeout despite a valid JWT, or times out joining a meeting, or never sees a callback event, the network and the credentials are the obvious suspects. The Zoom plugin's zoom-meeting-sdk-windows skill cautions against that reading: it lists all three as symptoms of running without a Windows message loop, the loop that dispatches the SDK's queued callbacks. Its remedy for callbacks that do not fire or for an auth timeout is to add that loop.